**Worked example: a Flutter app whose verification code never arrives**

Suppose a developer is building a Flutter app and wants to confirm that new users can sign up. The developer has added the Proxy Mail QA plugin from the Claude marketplace. The plugin includes a connector called Proxymail Qa, its link to `api.proxymail.qa`, along with skills that each handle one kind of test. What each skill does below is taken from the plugin's listing.

**Step 1: test the sign-up flow.** The fitting skill is `mobile-sign-up-testing`. Flutter is one of its five named targets, alongside iOS, Android, React Native and Expo. With disposable Proxy Mail QA inboxes, it tests sign-up, email verification codes, magic links (emailed sign-in links) and password resets. One method it offers is to drive the iOS Simulator.

**Step 2: investigate the missing email.** In this example, the verification code does not turn up. The developer switches to `email-delivery-troubleshooting`, which finds the reason and fixes the cause. Verification emails are in its scope, as are sign-up, login-code, magic-link, password-reset and invite emails. If the app's email provider is in sandbox or test mode, that case is covered too, with Amazon SES named as one such provider.

**Step 3: set up a repeatable check.** Once mail is flowing, the developer runs `auth-regression-pack`. It checks the sign-up, password reset and invitation emails and links, including link reuse and links that have been replaced. Because the check is repeatable and finishes with a report of what changed, the developer can run it again after later edits.